Four kinds of content are meant to stay out of a CLAUDE.md update. Anything the code already makes obvious is left out, and so is generic best-practice advice that is already covered. A fix that happened once and is unlikely to come up again is skipped, and a long explanation gives way to a single line where one line is enough. The aim is minimal edits, as set by the claude-md-improver skill in the CLAUDE.md Management plugin of anthropics/claude-plugins-official.